The `/legal-hold` skill in Anthropic's `litigation-legal` plugin collects six inputs to issue a hold: scope, custodians, date range, systems, urgency and effective date. The date range usually runs from the triggering event or earlier, through the present and ongoing. Systems include email, Slack/Teams, file shares, devices (with BYOD if applicable), Jira/Asana, CRM and legacy systems. On urgency, the skill says the notice goes out the same day if litigation has already been served or a demand threatening suit has been received.